**Adapting Claude to an advisory practice**

An advisory firm that wants Claude to work with its existing systems does not switch to a different model or adopt a standalone app. It adds a bundle of skills, called a plugin, from Claude's plugin directory. That bundle supplies links to the firm's current tools, prebuilt workflows and a setup process that guides the user. Anthropic calls this plugin, which is tuned for advisory practices, Claude for Financial Advisors.